A single certificate, PEM-encoded, no larger than 8 kB: that is what Anthropic expects in the file when you supply your own certificate authority (CA) to a Claude Enterprise MCP tunnel. Before uploading, confirm the certificate count, the encoding and the size. The 8 kB maximum is part of the file requirement for the tunnel's CA certificate.